**Q: First Claude call is accepted and refused, then the fallback retry dies with a 400. Same request. How?**

Being the same request is the likely cause. Client-side fallback, the beta SDK middleware on Claude Platform that retries refusals on your listed models, sends your original settings on the retry. The fallback model might not accept a setting that the first model did.

Read the 400 error to find the field it names. Then edit the fallback entry, meaning that model's item in your fallback list: give the field a different value, or set it to `null` to remove it from the retry.

An error of `thread_fingerprint_mismatch` has its own handling, described under Message threads in the client-side fallback reference.